A system prompt line such as "Think carefully before responding." is meant to make Claude reason more, and only a comparison shows whether it worked. The check for adaptive thinking on the Claude API sends identical requests with the line and without it, then looks at answer quality, latency, output tokens, and how often thinking occurs. It takes place before the change ships. For the effect over a sample of real traffic, the number to track is `thinking_tokens`, found in the response under `usage.output_tokens_details`.